**Q: Multi-line text field in a Claude Code mod: how tall does it get, and what happens on overflow?**

The height comes from the `rows` prop of the `Input` element. The field occupies the number of rows you set, capped at the height of the pane or band it's drawn in. With `rows: 4`, the field takes four rows if its pane or band is tall enough, and fewer if it isn't. When the user writes more than fits, the longer text scrolls inside the field while the field has focus.

This applies where multi-line fields are drawn: the terminal and the Desktop app, on Claude Code v2.1.301 or later. In the VS Code extension or on an earlier version, the field holds one line.